**Is checking the IAM roles and the bucket's KMS key a complete troubleshooting list?**

*I've always treated those as the only two ways an Enterprise Frontier Safeguards (EFS) bucket can break.*

The list is two items short. A customer-owned Amazon S3 bucket in EFS (beta) can stop working while its roles and its own KMS key are untouched.

First, look at your AWS organization policies. If a policy now keeps Anthropic out, add Anthropic's AWS account to that policy.

Second, see whether the workspace has a customer-managed key. That key is handled apart from the bucket's KMS key and has its own procedure, titled "If your key stops working", so follow those steps for it.